**How to Run a Quarterly Marketing Review with Claude**

This walkthrough is for a marketer who wants Claude's help in reviewing last quarter's campaigns and preparing content for the next quarter.

1. **Learn to bring in your own material.** If you have not yet given Claude a task involving your files, begin with "Getting started with Claude" on Claude Academy. It explains how to set up a task with your own files and tools, along with what Claude can do and how to write your first prompt.

2. **Get organized.** Projects is a Claude feature that can streamline your workflow by making conversations more organized and efficient. "Intro to Projects" on Claude Academy shows how to use it.

3. **Rank your channels.** Give Claude your campaign performance data and ask it to identify which channels performed best and which performed worst. For example: "Here is our campaign data. Which channels were strongest, and which were weakest?"

4. **Ask for budget recommendations.** After the analysis, Claude can give specific recommendations for reallocating budget in the next quarter. For example: "Given that ranking, how should we reallocate next quarter's budget?"

5. **Adapt your content.** Claude can transform one piece of content into several formats, adapted for different platforms and audiences. Share the original and name the destinations: "Rework this launch announcement for each platform we plan to fund, with each audience in mind."

Steps 3 and 4 correspond to the Claude Academy task "Analyze campaign performance," and step 5 corresponds to "Adapt content across platforms."